**Queueing user input in an async tool loop**

Chat applications built on the Claude Messages API with async tools need somewhere to park user text. The text has to stay back for as long as a run of Claude's code, an MCP connector call, or a server tool call remains unfinished. It can be released when a response arrives with none of those outstanding. Until then, the only blocks permitted in the `user` message are `tool_result` blocks.